Searching for a second agreement has taken up a developer's morning at a recycling firm. The firm's route-notes summarizer runs on Claude Platform, and of the two features its approved application covered, it wants only one. She expects to find terms written just for that one.

There are none to find. On Claude Platform, one set of terms covers both Enterprise Frontier Safeguards (EFS), which is in beta, and Enterprise Data Controls. A company that wants only Enterprise Data Controls accepts the EFS terms, the same as a company that wants EFS.

She reaches them through the setup prompts in the Verification Portal, Anthropic's site for applying to programs. There she confirms the program requirements and accepts. Because the firm can't undo acceptance on its own, it should learn beforehand what getting access changes for its linked organizations.